**The competitor record in asset-comps `findings.json`**

A competitor record in `findings.json`, the research file of the asset-comps skill in Anthropic's anthropics/life-sciences repository, covers more than efficacy and safety. It gives the drug's stage with region, a detailed mechanism of action, dosing and route, limitations and positioning. Its `timeline` states whether the drug is ahead of, level with or behind the subject asset (the drug being analyzed) in development. If the drug is marketed, `commercial` holds publicly reported sales or market share. The `differentiation_vs_subject` field says how the competitor compares to the subject asset.